**Does the claims agent in the Claude Cookbook's cost optimization notebook only approve or deny? What else can it do?**

It has four ways to finish, not two. In "Cost Optimization on the Claude API," the claims adjuster agent for the fictional Acme Insurance has these terminal verdicts, which the agent loop watches for:

- `approve_claim`
- `deny_claim`
- `route_to_supervisor`
- `refer_to_siu`

Separately from the verdicts, the agent has eight investigation actions that it calls through tools. These include pulling the claim, the policy, the fraud score, the repair estimate and the photos. The Python notebook defines the tool schema alongside the system prompt, and the two together make up the agent's fixed prefix, the content in place before the first user turn.